An overnight test run failed, and Hana, the release manager for a ticketing app, needs to see which tests broke and what the screen looked like when they did. She wants Claude to pull those details for her.

The `cypress-cloud-cli` skill in the Cypress plugin for Claude does this by running the cy-cloud CLI, a command-line tool for Cypress Cloud. Through it Claude can inspect Cypress Cloud organizations, projects, runs, specs, tests, failure screenshots and Test Replay data. That range covers her question from the run itself down to the screenshots of individual failures. The skill is meant for cases where the user mentions Cypress Cloud or cy-cloud, so Hana names one of them in her request, for example by asking Claude to use cy-cloud to inspect last night's run and its failure screenshots.